**Forum answer: "I run a small LLM router. Are Claude user profiles meant for me?"**

*Question.* My router forwards requests from about forty outside developers to the Claude API under my organization. I already put each developer's handle in `metadata.user_id`. Do I need user profiles too?

*Answer.* Routers are among the intended users, along with gateways, resellers and any company that offers Claude in a product or service to people outside the company. A user profile lets Anthropic tell one end customer's requests apart from yours and from other customers'. An end customer can be a single person or a whole company, so a solo developer and a ten-person studio each count as one.

Your `metadata.user_id` value is free text. Without user profiles it is the most that distinguishes your developers' requests, and an enforcement action triggered by one of them can still land on your whole organization.

Whether profiles are mandatory depends on who each request is for:

- Customers who get zero data retention (ZDR) from you on certain models: required.
- Customers who use an Anthropic program, such as the Cyber Verification Program, through your router: required.
- Your remaining customers: required if Anthropic has told you that your platform must use user profiles.
- Your own usage, such as the requests you send while testing the router: not needed.

If Anthropic hasn't said anything to you about it, or you're unsure about part of the product, ask your Anthropic account team. A small operation may have no account team, and in that case the question goes to Anthropic support. One situation calls for asking before you create any profiles: a product whose end users (the people outside your company who use it) cannot direct or prompt the model.